**Q: When should I go beyond the basic comps template in Anthropic's financial-services repo?**

Only when needed, according to the comps-analysis skill in anthropics/financial-services. The skill starts from a simple comparable company template and names four situations that justify more detail. If seasonality matters, include both quarterly and LTM (last twelve months) figures. If cash generation is the key story, add free cash flow (FCF) metrics. Where the sector calls for it, include industry-specific metrics, such as Rule of 40 for SaaS companies. And if the peer set has more than 5 companies, add more statistics rows beyond the Median, 75th percentile and 25th percentile rows of the simple template.